Half of a middle school class got the same percentage problem wrong on Friday's test, and their teacher has a column of crosses in his gradebook with no idea what the students were thinking when they answered. A score tells him who missed the question and little about why. Eedi's listing in the Claude marketplace addresses this gap. It describes Eedi's math questions as Diagnostic Questions, and says that they "go beyond right and wrong to reveal student thinking and deepen insights." The listing also says the plugin helps reveal student strengths and misconceptions. These are claims made in Eedi's listing. The teacher can look for such questions by adding the Eedi plugin to Claude from its page on claude.com.